`client.beta.sessions.create(...)` starts a session in Claude Managed Agents (beta) from Python, and your client then sends events to that session and receives events from it. It stands in for the two Claude Agent SDK entry points, `async with ClaudeSDKClient(...)` and `query(...)`. The same operation is available as `ant beta:sessions create` in the CLI and as `POST /v1/sessions` with curl. Here `agent` and `environment` are objects created earlier:

```python
session = client.beta.sessions.create(
    agent={"type": "agent", "id": agent.id, "version": agent.version},
    environment_id=environment.id,
)
```